**Q: What happens if we start using our CVP access for customer work while we're still sorting out the extra approval? We're already in the program, so is it really a big deal?**

Yes, it can cost you your place in the program. Serving customers through a service or product without explicit approval violates the terms of Anthropic's Cyber Verification Program (CVP) and is grounds for removal.

By default, CVP access is allowed only for internal use, meaning security work on your own organization's code, products, and infrastructure, along with independent bug bounty research and coordinated disclosure within the program's rules. Customer-facing work needs a separate approval for each service or product. Apply in the Verification Portal and wait for that approval before you serve customers through the offering.